Bank reconciliations, intercompany reconciliations and reconciliations between the general ledger (GL) and a subledger can each be performed with the Finance plugin for Claude. The work consists of checking GL balances against another record, which may be a subledger, a bank statement or data from a third party. The skill that carries this out in the plugin is named `reconciliation`.